**We update our agent often, but my regression tests need sessions that run one fixed version. Is that possible in Claude Managed Agents?**

Yes. The `agent` parameter on session create in Claude Managed Agents (beta) accepts three forms, and the pinned reference is the one for your tests. In Python:

```python
# bare string: uses the agent's latest version
agent="agent_abc123"

# pinned reference: uses the version you name
agent={"type": "agent", "id": "agent_abc123", "version": 3}
```

A bare string always resolves to the latest version, so tests written that way pick up whatever was updated last. The third form is an object with `type` set to `agent_with_overrides`, which replaces selected fields of the agent for that session only. To see which versions exist, call `client.beta.agents.versions.list`.